The "Meeting Details with Event Subscription" use case, part of the partner-built Zoom plugin for Claude in anthropics/knowledge-work-plugins, relies on two of the plugin's skills and chains them in a fixed order. The first is **zoom-rest-api**, whose purpose is to retrieve meeting details. The second is **webhooks**, whose purpose is to subscribe to meeting events and receive them. The guide numbers them 1 and 2 in its table of skills needed.